An alert fires at a music-streaming company: an outside party is both writing objects to one of its cloud buckets and reading them again. The on-call engineer recognizes the bucket as the one attached to a Claude Platform workspace and considers blocking the reads, assuming that Anthropic only needs to deposit data.

Both directions are part of customer-owned storage, the bring-your-own-storage arrangement that Enterprise Frontier Safeguards (EFS) allows. Anthropic's systems write the organization's Sealed Safety Data to the organization's bucket, then read it back to run automated safety monitoring. That monitoring checks prompts and responses for misuse in every EFS workspace, and it is fully automated, so no person sees the content at this step.

The reads therefore serve a defined purpose in the EFS design. For an Amazon S3 bucket, AWS CloudTrail is the place to look at Anthropic's calls.